The first-run question in Claude Desktop was added for third-party (3P) deployments in v20.3155.1 (2026-12-24). It asks people who open Claude for the first time on a computer what kind of work they do. Where the administrator set up a connector, a plugin, or a marketplace, a guided setup then runs as the person's first task. That task uses tokens at the organization's model provider, and no setting turns this off.